The Claude Financial Data Analyst quickstart from Anthropic accepts three kinds of uploaded file. Text and code files are allowed, including .txt, .md, .html, .py, .csv and others. Images can be uploaded as well. PDF documents work with one limit: they must be regular PDFs that contain text, because scanned documents are not supported by the app.